**Attach Bundle on a channel or workspace that already has the Bundle**

Attach Bundle is the call in Anthropic's beta Claude Tag API that attaches a Bundle to a Slack channel or Slack workspace, and the attachment is represented by a Bundle Target. If the Bundle is already attached to the channel or workspace named in the request, the call returns the existing Bundle Target.

```
POST /v1/organizations/claude_tag/bundles/{bundle_id}/targets
```